**Finding and deleting a Zoom Contact Center recording**

A list of recordings comes back from GET `/contact_center/recordings` in the Zoom Contact Center API; the operation ID is `listRecordings`. Erasing one particular recording needs its ID in the path: DELETE `/contact_center/recordings/{recordingId}`, known as `deleteRecording`. The Zoom plugin's Contact Center reference notes that scopes are defined per operation, so the exact scopes should be checked on each operation's Zoom API Hub page before implementation.